An app that is not the host of a Zoom meeting can obtain raw streaming permission while the meeting is running, and it learns of the grant through the `onRawLiveStreamPrivilegeChanged` callback. The Windows Meeting SDK sample in the Zoom plugin for Claude sends two wide strings with the request, the bot name `L"My AI Bot"` and a description URL, using the `IMeetingLiveStreamController` method `RequestRawLiveStream()`.

```cpp
// If you're not the host, request permission
IMeetingLiveStreamController* streamCtrl = meetingService->GetMeetingLiveStreamController();
streamCtrl->RequestRawLiveStream(L"My AI Bot", L"https://example.com/description");

// Listen for onRawLiveStreamPrivilegeChanged callback to know when granted
```